**Questions and answers: what loaded skills cost in Claude Code**

*Does a loaded skill cost anything?*
Yes. In Claude Code, each skill that loads uses part of the conversation's context, which is the room available in that conversation. This holds for every loaded skill, including one that is never put to use.

*How can a user tell which skills are idle?*
The `/skill-doctor` command answers this. The Claude changelog describes it this way: "/skill-doctor now lists which loaded skills go unused in Claude Code and what each one costs in context."

*What two things does the command report?*
The first is usage: which of the loaded skills go unused. The second is cost: how much context each one takes. Cost is given skill by skill, so a user can see what a particular skill occupies.

*What is a user meant to do with the list?*
The list is for pruning, which means removing the skills the user doesn't need. Someone who sees an unused skill on the list can weigh its context cost against any need for it, then keep it or drop it.

*Why have a command for this at all?*
Because loading a skill always consumes room in the conversation, the choice of which skills to keep affects how much room is left. `/skill-doctor` shows which skills to remove, and the user no longer has to guess.